Every morning a support lead named Hana opens Claude and works across the same four connected services in quick succession. She wants all four ready from the first message, with no pause while Claude goes looking for one.

**Always available** fits her routine. It is one of three modes in Claude's Tool access setting, which controls how connectors (connected services) load. In this mode, all of her connectors are loaded at the start of the conversation, so Claude can use any of them immediately, without extra steps.

The cost is space: Always available uses more of the conversation upfront than loading selectively would. It suits fewer than 10 connectors in constant use, as Hana has. She types "/" in the chat, mouses over "Connectors," then "Tool access," and picks it for that conversation.